**How a gap in the documents reached the final answer**

Apple's Q1 FY2023 statements contained operations, balance sheet and cash flow figures but no MD&A (management discussion and analysis) explaining why sales moved. The Claude Haiku 5.5 sub-agent extracting from that PDF marked the key contributors as "Not reported in this document." Claude Opus 5.5, which wrote the answer from the combined extracts, added an important caveat: management's explanations were not included, so its contributors came from the reported category and segment numbers rather than management's stated reasons. This happened in the sample run of "Using Haiku as a sub-agent," the Claude Cookbook recipe published March 13, 2024.